**Q: Backslashes or forward slashes in Agent Skill paths? My command is `python scripts\validate_form.py`.**

Forward slashes, everywhere. Windows-style paths with backslashes should not appear in an Agent Skill, so rewrite the command:

```bash
python scripts/validate_form.py
```

The rule covers all paths in the Skill, including script commands and pointers to reference files such as `reference/finance.md`. File paths matter because Claude navigates the Skill's directory like a filesystem, using bash to read `SKILL.md` and other files when needed. "No Windows-style paths" is an item on Anthropic's pre-sharing checklist, under code and scripts, so search your files for backslash paths before you share the Skill.